**A quiet Slack thread still receives page comments**

Suppose a dashboard was published from a Slack channel thread and nobody has posted in that thread for some time. A comment that someone sends to Claude on the dashboard still reaches the session behind the publishing thread. The commenter should look for the response in two places, since Claude may reply in the page's comment thread, in the Slack thread, or in both. Claude Tag routes comments this way for pages it published from a channel or from a thread in a channel.